**`BetaToolBash20241022`**

`BetaToolBash20241022` is a bash tool definition in the Claude API's beta Messages API (`POST /v1/messages`). Its `type` is `"bash_20241022"` and its `name` is `"bash"`. Five further fields are optional: `allowed_callers` (an array), `cache_control`, `defer_loading` (a boolean), `input_examples` (an array of maps) and `strict` (a boolean). With the optional fields omitted, the definition looks like this:

```json
{"type": "bash_20241022", "name": "bash"}
```